**503 from the local sessions list: can tags really cause that?**

*I don't even use tags. A colleague says they can take down my whole Claude Compliance API request.*

Your colleague is right. All three local session endpoints (list, retrieve, and messages, for Claude Enterprise organizations) return a `tags` object, which holds labels such as cost codes that users set on local Claude Code or Cowork sessions. When the API can't read the tags of a single session, the entire request fails with a 503 error. You don't get a partial page with that session omitted or its tags blanked.

Retry the request with backoff, waiting longer between attempts. Make sure that your job doesn't record the failed call as an empty result.